**The 403 code listed for updating default Claude Code managed settings**

Among the specific error codes listed for Update RBAC Group Default Claude Code Managed Settings, one uses HTTP status 403, while the other five use 400. A client calling `POST /v1/organizations/claude_code/managed_settings/rbac_group_default` finds it by reading `error.details.error_code` in the response body, where the value is `sandbox_egress_restricted`. The Claude API's general HTTP errors can occur too. Access to this beta endpoint is limited to Claude Enterprise organizations.